**Q: Won't a Claude company digest just be a long dump of every Slack message from the week?**

No. Claude reads across the channels you have connected, filters for the important discussions, and organizes the updates into sections by topic. In Claude Academy's example newsletter, the section navigation was Briefing, Product, Customers, Company and Outlook. What you receive is a clear summary of events, so you don't have to piece the story together from various messages yourself. To steer the result, tell Claude which week to cover and which channels or topics matter most, after enabling the Slack connector and the Google Drive and Gmail integrations in Settings > Connectors.